**Q: How is Harvey using Claude Managed Agents, and what results did it see?**

A: Harvey uses Claude Managed Agents to coordinate complex legal work such as long-form drafting and document creation. It also uses dreaming, a scheduled process that reviews agent sessions and memory stores and curates memories. With dreaming, Harvey's agents remember what they learned between sessions, including filetype workarounds and tool-specific patterns. Completion rates went up about 6x in Harvey's own tests, a result that Anthropic reported in its May 19, 2026 announcement, when dreaming launched as a research preview.